**policy-monitor watches internal drift, not regulation**

`policy-monitor`, a skill in the `ai-governance-legal` plugin of anthropics/claude-for-legal, monitors internal practice drift, meaning the gap that opens when an organization's approved AI practices move ahead of its written AI policy. It does not track external legal changes and does not catch incoming regulations. That job is assigned to a different skill, `reg-gap-analysis`.